**Q: We're on Claude Team and want our directory to add and remove people automatically via SCIM. Where's the switch?**

Team doesn't have one; SCIM provisioning is limited to the Claude Enterprise plan.

On Enterprise, with single sign-on configured and SCIM directory sync enabled, anyone assigned to the Anthropic app in your Identity Provider is provisioned automatically, up to the total number of seats on the plan. If the plan has multiple seat types, they are handed out from the highest available to the lowest. On a single-seat Enterprise plan, every user gets the Enterprise seat.

Removal is synced too: taking someone out of the Identity Provider automatically removes them from Claude.